# Troubleshooting: a skill is missing or the wrong one loads in an MCP host

This entry is for hosts that implement the MCP Skills Extension (SEP-2640, created 2026-04-23, Final status), which lets a Model Context Protocol server publish Agent Skills and enumerate them with `skills/list`.

**Symptom 1: a server lists two skills, and the host shows one.**

*Likely cause:* both entries have the same `name`, and the host stored them by name. A name comes from the final segment of the skill path, so `acme/billing/refunds` and `acme/support/refunds` both yield `refunds`. A nested skill can also match a top-level skill's name. Servers SHOULD keep names unique in a listing, yet hosts are forbidden to rely on that.

*Fix:* keep both entries and tell them apart. The extension says a host MUST disambiguate entries that collide within one listing, and it offers their distinguishing path segments as one way, here `billing` and `support`. Silently dropping one entry is not allowed, and neither is silently preferring one.

**Symptom 2: after a new server is connected, a familiar name loads different instructions.**

*Likely cause:* skills from different origins share one namespace. An origin is a particular MCP server or the host's own filesystem skills, and the newcomer has taken over a name that another origin already used.

*Fix:* resolve colliding names inside a per-origin namespace, and identify each server by a label that the host assigns. An MCP-served skill MUST NOT silently shadow a same-named skill from any other origin, and it MUST NOT be silently substituted for one. The rule covers skills from another server and local filesystem skills alike.